**Agents, environments, and the event stream: what each one offers**

Three parts of Claude Managed Agents (beta) each give a developer a different kind of control. Agent configurations are reusable and versioned. Environments let you customize networking and sandbox settings. The session event stream lets you handle events and steer the agent while it runs. In the Python SDK, the version is visible on the object returned by `client.beta.agents.create`:

```python
print(f"Agent ID: {agent.id}, version: {agent.version}")
```